Prompts and model replies are not retrievable through Anthropic's Compliance API when they come from Claude API workloads authenticated with an API key, or when they were produced in Claude Console. A developer planning an export should count both categories as out of scope. The single case in which such text can surface is when a message has been flagged, and that flagged message is returned by the Safety Cases API.